**Deleting a Claude skill version on Google Cloud, the Anthropic managed setup: where do the project and workspace go, and what token do I use?**

Both the Google Cloud project and the workspace ID are part of the URL, ahead of the `/v1/skills/...` path. The bearer token is an access token printed by `gcloud`. The beta Delete Skill Version call looks like this on Google Cloud (Anthropic managed):

```bash
curl https://claude.googleapis.com/v1/projects/$ANTHROPIC_GOOGLE_CLOUD_PROJECT/locations/global/workspaces/$ANTHROPIC_GOOGLE_CLOUD_WORKSPACE_ID/invoke/v1/skills/$SKILL_ID/versions/$VERSION \
    -X DELETE \
    -H 'anthropic-version: 2026-10-21' \
    -H "Authorization: Bearer $(gcloud auth application-default print-access-token)"
```

The location segment is `global`, and `/invoke` sits between the workspace ID and the skills path. The shell runs `gcloud auth application-default print-access-token` and inserts its output into the `Authorization` header.